Claude's Ultra plan, the renamed Max 20x, treats accounts differently depending on whether they are verified. As Anthropic described it on October 30, 2026, a verified account on Ultra has no five-hour usage limit. An account that isn't verified yet is subject to a temporary limit. Anthropic also notes that additional usage limits may apply.